**Where an output schema belongs in a token counting request**

When a request you want to count includes a schema for Claude's output format, place it at `output_config.format` in the body sent to the Claude API's beta token counting endpoint, `POST /v1/messages/count_tokens`. Older code may set the same kind of schema through a top-level field instead. That field, `output_format`, is marked deprecated: `output_config.format` supersedes it, and a future release will drop it, so such code should move the schema to the new location.